A property photographer's captioning tool lowers effort once the listing text is approved. It works on Claude Fable 5.1, but an older configuration file still points to Claude Fable 5, and those jobs end in a 400: `output_config.effort requires a model that supports per-turn effort; this model does not`.

The tool uses per-message effort, the beta feature in which an empty `system` message sets a new level mid-conversation. This error says that the model lacks the feature, as Claude Fable 5 does. The remedy is a supported model, such as `claude-fable-5-1` or `claude-opus-5-5`.

The wording differs on Amazon Bedrock. There, unsupported models, and Claude Opus 5 as well, return `Extra inputs are not permitted`. A missing `mid-conversation-output-config-2026-07-01` beta produces an error containing the same words, so on Bedrock both the model and the beta value deserve a check.